**The `report` query in tres-report-create**

The `report` GraphQL query is how the `tres-report-create` skill (TRES Finance plugin for Claude Code) verifies and polls an export. It receives the exact `exportName` from the trigger as `name`, `"-created_at"` as `ordering`, and `1` as `limit`. Verification selects only `results { id name status }`, while polling asks for more fields:

```graphql
query($name: String, $ordering: String, $limit: Int) {
  report(name: $name, ordering: $ordering, limit: $limit) {
    results { id name status link reportSize exportFormat createdAt }
  }
}
```

```json
{ "name": "<the exportName from Step 1>", "ordering": "-created_at", "limit": 1 }
```